**Redrawing a mod's pane without calling `$.ui.invalidate`**

After changing a module variable, a Claude Code mod has to call `$.ui.invalidate('ui.render')` so that its panes and other render sites show the new data. One kind of value skips that step: the write itself causes Claude Code to redraw whichever sites read the value. Values kept in `$.state` behave this way. Moving a pane's counter from a variable into `$.state` therefore lets the button's callback write the new count and leave out the invalidate call.